**We're a small private equity shop on Chronograph, and I'd like to know what we'd actually get out of the Chronograph GP plugin for Claude. What does it produce?**

The listing for Chronograph GP names five kinds of output, all built against your Chronograph data:

1. Portfolio-company one-pagers.
2. Fund quarterly review packs, each covering a single fund.
3. Markup/markdown briefs, which report the companies whose valuations were marked up or down in the period.
4. TVPI attribution, which breaks a fund's total value or TVPI (total value to paid-in capital) into contributions by company.
5. Budget-vs-actuals analysis, which sets each company's operating actuals against its plan.

Each of the five has a matching named component in the plugin, such as `chronograph-markup-markdown-brief` for the briefs.